**Which running result is this?**

Two different results can exist for a slow call that hasn't finished: the immediate answer that lets Claude continue, and an update with output produced since then. After you extend the sample Python async tool loop for the Claude Messages API with progress updates, `add_results`, the function that places results in `messages`, must know which one it is dealing with. Reading the `tool_result` block's `status` field won't settle the question, because that field holds `"running"` for both.